# Troubleshooting: AWS timeouts in Claude Code on Amazon Bedrock

## `AWS default-chain credential resolve timed out`

**Cause.** Claude Code caches AWS credentials in memory, and it fills that cache by resolving the AWS default credential provider chain. That resolve gets 60 seconds. The error means it did not finish within the limit.

**If a step is stuck.** Look for something like a `credential_process` helper that is waiting for input it has no way to receive.

**If the sign-in is merely slow.** Some chains run an interactive sign-in that legitimately takes more than a minute, such as browser-based SSO with MFA through a wrapper like `aws-vault`. Raise the limit with `CLAUDE_CODE_AWS_CHAIN_RESOLVE_TIMEOUT_MS`. The unit is milliseconds, so this example allows two minutes:

```bash
export CLAUDE_CODE_AWS_CHAIN_RESOLVE_TIMEOUT_MS=120000
```

**A related setting.** With `CLAUDE_CODE_SKIP_AWS_CRED_CACHE=1`, API requests resolve the chain free of this limit. The setting also disables caching, so the chain is resolved again on every request.

## `Timed out after 60s waiting for AWS`

**Where it appears.** This message comes from the Bedrock setup wizard, opened with `/setup-bedrock`, during credential verification.

**Cause.** The wizard applies the same limit as chain resolution to each AWS call it makes while verifying your credentials, and one of those checks exceeded it. The limit also governs the credential lookup that precedes each model check.

**Exception.** The wizard does not apply this limit when you authenticate with an Amazon Bedrock API key.